**Per-model token limits in a Claude request router**

*My router picks between Haiku 5.5, Sonnet 5.6, Opus 5.6 and Fable 5.2. Do I need a lookup table of context and output ceilings for synchronous calls?*

For those four models, every row would be identical. Claude Haiku 5.5, Claude Sonnet 5.6, Claude Opus 5.6 and Claude Fable 5.2 each have a 1M-token context window, and each has a max output of 128K tokens on the synchronous Messages API. Route on what does vary between them, such as price, comparative latency, default effort and knowledge cutoff.

Batch traffic is a separate case. On the Message Batches API, Claude Haiku 5.5 supports up to 300k output tokens with the `output-300k-2026-03-24` beta header, and the other three are not listed for it.